While rewording a long instruction about a database migration, Ahmed wipes out a chunk of text with a keyboard shortcut and then has to listen to the whole line again to learn what disappeared.

With screen reader mode on, Claude Code announces the deleted text whenever he removes a word or a line with one of its text editing shortcuts. The announcement covers:

- Deleting words with `Ctrl+W` or `Alt+D`, with `Option+Delete` on macOS, or with `Ctrl+Backspace` on Windows.
- Deleting to the start of the line with `Ctrl+U` or `Cmd+Backspace`.
- Deleting to the end of the line with `Ctrl+K`.

Screen reader mode is Claude Code's opt-in plain-text interface for screen readers such as VoiceOver and NVDA. Ahmed runs Claude Code over SSH, so he sets `CLAUDE_AX_SCREEN_READER` to `1` on the remote machine where Claude Code runs.